Staff at a regional nonprofit keep asking their systems administrator, Ngozi, why they cannot yet ask Claude questions across all the organization's tools. They heard that the feature was already switched on for their plan.

They heard correctly, but a step remains. As of October 16, 2025, Claude's enterprise search was enabled for all Team and Enterprise organizations. Enterprise search lets Claude search a company's connected data sources in one place, through a shared project that carries the company's name. Being enabled does not make it usable, because admins have to customize the project and curate data sources for their organization before teams can use it. Ngozi therefore has two tasks: customize the project and curate the data sources. After she sets it up and connects the essential tools, everyone in the nonprofit gets access automatically.